A freelance developer, Callum, wants his Go command-line tool to fetch his organization's record from the Claude API at startup. He begins adding a config flag for an organization ID, expecting that the lookup needs one.

The flag is unnecessary. In the Anthropic Go SDK (anthropic-sdk-go), the beta method `client.Beta.Organization.Get` accepts only a context. It has no organization ID argument and no params struct, unlike methods such as `client.Beta.Tunnels.Get`, which take an ID and params. The request goes to the fixed path GET /v1/organizations/me, and the method returns `(*anthropic.BetaOrganization, error)`. The service name is the singular `Organization`, while the URL uses the plural `organizations`.

```go
// client is an existing SDK client
org, err := client.Beta.Organization.Get(ctx)
if err != nil {
	return err
}
```